Spotting training patterns, getting suggestions for improvement and being cheered on are the uses that one Claude marketplace listing offers as examples. All three rest on the same ability, which the listing states as "You'll be able to ask questions about your Strava performance." The integration making these claims is Strava, listed on claude.com.